**The Trimble SketchUp Connector for Claude: An Overview**

Among the listings in the Claude marketplace is a connector from Trimble SketchUp, summarized there with the line "Create and iterate 3D models for use in SketchUp." Its purpose is to turn a conversation with Claude into a 3D model.

The starting point is a description. A user tells Claude what they want to build, and Claude generates models that the user can open, refine and share. The listing offers three examples of such a subject, and they span different scales: a piece of furniture, a room addition and a site concept.

Trimble SketchUp's listing also addresses who can use the connector. It states, "No modeling experience required to get started." The claim is worded around getting started, which means that a person can begin by describing an object or a space in conversation without having modeled in 3D before.

Three tools come with the connector, and their names are written in lowercase with underscores:

- `build_model`
- `get_docs`
- `save_model`

A reader who wants to remember the connector can hold on to four points. It produces 3D models intended for use in SketchUp. It works from the user's description of what to build. Its listing says that newcomers need no modeling experience to begin. It provides three tools, named `build_model`, `get_docs` and `save_model`.